# Case study: what a network lockdown can do to CMEK

A company that uses customer-managed encryption keys (CMEK) with Claude tightened network rules across its clouds over one week. Its key administrator kept notes on how each symptom was traced.

**Monday.** Requests in one workspace began returning the 400 error `cmek_key_network_blocked`. Nobody had touched the key, which fits this error: the key can be healthy while a KMS firewall or IP allowlist stops Anthropic's request. Allowing Anthropic's published IP addresses in the network rules resolved it. Had the rules looked correct, the next step was Anthropic support.

**Wednesday.** A workspace on an AWS KMS key returned a different 400, `cmek_key_disabled`:

```text
Customer-managed encryption key is disabled or revoked. Re-enable the key to restore access.
```

This error means that the key management service refused Anthropic's call, and its causes have an order. The key wasn't disabled. Anthropic's access hadn't been removed. Two AWS-only causes remained. The key policy listed workspaces and included this one, which cleared the first. The second was the answer: a new IP condition in the policy blocked Anthropic's outbound IP addresses. The administrator fixed the condition and read up on the two limits that apply when access returns.

**Friday.** A new Azure Key Vault key failed verification. The administrator first confirmed that it was a supported type and not an AES key shorter than 256 bits, since either flaw means creating a supported key and adding that one instead. The key was fine. The vault's network rules were blocking Anthropic, as a comparison with the vault settings Anthropic needs showed.